**After every customer has moved to their own token**

Once all requests for Linked billing customers (Claude Platform OAuth, beta) carry each customer's own access token, the tokenless path through the operator service account can be closed. Closing it removes one class of mistake, in which code names the wrong user profile and somebody else receives the bill. It also adds a dependency, because from that point no customer's requests work unless their tokens keep being refreshed. The Claude Console offers this as **Disable operator-only tokenless authentication**, and the API calls it `disable_operator_only_auth`.